Rafael's expense-report server runs on his laptop, and redeploying it to the cloud after every small change is wearing him out. He would rather have Claude talk to the laptop copy.

Claude reaches an MCP (Model Context Protocol) server from Anthropic's infrastructure, so a server on a developer's own machine needs a public URL. Rafael can get one with a tunnel, such as Cloudflare Tunnel or `ngrok`, and then add the tunnel URL to Claude as a custom connector, a connector added by URL. This is also the recommended pattern for iterating on MCP Apps.

A tunnel exposes the local server to the public internet. Rafael keeps authentication enabled on his server the whole time it is tunneled, and he shuts the tunnel down when he finishes testing. On Team and Enterprise plans, an Owner adds the connector for the organization.